A subtitle-translation service checks for refusals only when a turn finishes, and it missed one that arrived while a glossary lookup was waiting. Runtime kept adding up afterwards.

In a Claude Managed Agents session created with `async_tools={"type": "enabled"}`, refusals and errors can stop the agent but leave its scripts open. Runtime accrues while they work, and can also accrue while the server has paused them because the agent has a lot of unread output. Read `session.error` events and check every idle, including one with `requires_action`. In Python:

```python
if event.type == "session.error":
    print(event.error.message)  # scripts can stay open, so keep reading
elif event.type == "session.status_idle":
    if event.stop_details and event.stop_details.type == "refusal":
        print("The agent refused")
```

Only an idle reports a refusal, and one might never come. A `running` session that has gone quiet can need a `user.message` or a `user.interrupt`, which ends the scripts.